**Q: Any customer numbers for Anthropic's Citations feature?**

Endex reported some. The company uses Claude to power an Autonomous Agent for financial firms, and its CEO, Tarun Amasa, was quoted in Anthropic's June 23, 2025 announcement of Citations, the API feature that lets Claude reference passages in source documents. He said: "With Anthropic's Citations, we reduced source hallucinations and formatting issues from 10% to 0% and saw a 20% increase in references per response." According to Amasa, this removed the need for elaborate prompt engineering around references and improved Endex's accuracy when conducting complex, multi-stage financial research. These figures are Endex's own account of its results.